The rivet-sdk skill in the partner-built Zoom plugin ends its Zoom Rivet lifecycle with an "Operate and upgrade" step containing two pieces of advice. A Rivet app should persist its OAuth tokens and state so that restarts are stable. For version upgrades, the skill advises using a changelog plus TypeDoc workflow. This is the eighth step, coming after the app has begun processing API calls and events.